# Why Classmethod Chose Claude Code

Classmethod is a Japanese cloud integrator. It adopted Claude Code, an AI agentic coding tool designed as a command-line interface (CLI), to practice AI-driven development in the face of chronic engineering labor shortages. Anthropic's customer story about the company credits the adoption with productivity gains of up to 10x.

The problem that led to the decision was one of time. Classmethod described its earlier situation this way: "Engineers were unable to dedicate sufficient time to the tasks they should be focusing on." Projects required more developer hours than were available, and the gap kept widening. That gap threatened the company's ability to meet client expectations while maintaining code quality.

Classmethod evaluated multiple AI agentic coding solutions before choosing. The deciding factor, in the company's words, was that "the quality of the generated code was significantly superior to that of other products." An initial pilot was part of the picture. According to Anthropic's account, Claude Code showed exceptional accuracy and faithfulness to instructions during the pilot, and the code it generated was practical and optimized for Classmethod's specific technology stack.

Ease of adoption was a further advantage. "It has a low learning curve as a CLI tool," Classmethod said, and it noted that Claude Code integrated seamlessly with its existing development environments. Anthropic's story describes the learning curve as virtually zero, a description that applies to developers who were already comfortable with terminal workflows.